`pagingEachItem()` is a method on the page object that a list call returns in the Anthropic PHP SDK. It yields items from all pages, beginning with the current page and continuing through those after it, and it makes additional network requests to do so. Its narrower counterpart, `getItems()`, gives you the current page's items and nothing beyond them.

```php
$client = new Client();

$page = $client->beta->messages->batches->list(limit: 20);

foreach ($page->pagingEachItem() as $item) {
    echo $item->id, PHP_EOL;
}
```